**Connectors API prerequisites**

The Connectors API, a part of the Admin API covering connectors and connector requests, is a beta for Claude Enterprise organizations. Organizations with HIPAA readiness enabled can't use it. Each request carries the beta header shown below, and the endpoints answer 404 Not Found when it's absent. This call uses a Compliance Access Key with `read:compliance_org_data`, which works while the Compliance API is on:

```bash
curl --fail-with-body -sS \
  "https://api.anthropic.com/v1/organizations/connectors" \
  -H "x-api-key: $ANTHROPIC_COMPLIANCE_ACCESS_KEY" \
  -H "anthropic-version: 2026-10-21" \
  -H "anthropic-beta: ce-connectors-2026-09-16"
```